Because one organization's infrastructure may look different from what is expected, an unusual-looking configuration value should not stop an admin from generating a Claude Office add-in manifest. Such a value therefore draws a warning about its shape, and generation continues. An unrecognized key name gets no such allowance: unknown keys cause a hard failure. This split between strict checking of key names and warn-only hints for values is how the `build-manifest.mjs` script in the claude-for-msft-365-install plugin handles its `key=value` arguments.